A developer maintains an integration test suite for a customer-support bot. Every test run starts a fresh agent conversation, and after a few weeks hundreds of throwaway runs have piled up. She wants a teardown step that removes each one once its assertions finish.

In Claude Managed Agents, a beta API, each such run is a session, created from an existing agent and environment. The Ruby SDK removes one with `client.beta.sessions.delete`, which takes the session ID as a positional argument:

```ruby
session = client.beta.sessions.create(
  agent: agent.id,
  environment_id: environment.id,
  async_tools: {type: "enabled"}
)

# run the test, then clean up
client.beta.sessions.delete(session.id)
```

Agents are persistent, so the suite creates the agent once, stores its ID and passes that ID to each new session. The per-test cleanup targets only the session. Environments have a separate call, `client.beta.environments.delete`, which works only if no sessions reference the environment.